**Q: If I'm reading things right, the individual people inside a Zoom campaign contact list have their own scopes, separate from the list itself. Is that so?**

That's correct. The Zoom plugin for Claude's classic OAuth scopes reference lists `contacts` scopes for the entries in an outbound campaign contact list, distinct from the `contactlist` scopes that cover the list.

`contact_center_outbound_campaign_contacts:read:admin` covers Get a campaign contact list's contact and List campaign contact list contacts. `contact_center_outbound_campaign_contacts:write:admin` covers Create a campaign contact list's contact, Update contact on a campaign contact list and Remove campaign contact list's contact.